The writing style guide in Claude for Outlook (Claude for M365) is built from the user's sent mail. The add-in reads that mail only when the user has just agreed to it, once for each agreement, and it stores no standing agreement. Loading the add-in, a new chat, a change of user, a timer, or an earlier attempt that failed never starts the read. To build the guide, the add-in sends recent sent mail, with the first recipient's address of each message, to the model endpoint that the deployment is configured for.